**My Claude Managed Agents loop runs whatever `session.status_idle` lists. Does that still work once I turn on async tools?**

No, it needs changing. Async tools (part of the Managed Agents beta, header `managed-agents-2026-04-01`) let the agent keep working while its tool calls run, so a client built for sessions without them has to be updated first. Trigger your work from each call's own event, such as `agent.custom_tool_use`, instead of from the list on an idle event. The same call can show up in several idle events, which means a loop driven by those lists would execute it repeatedly. Track the IDs of calls you have started, and run each call exactly once.